**Sketch MCP server: assets and code**

Sketch's MCP server covers two kinds of output work with Claude, according to the Sketch listing on the Claude marketplace. One is organizing and exporting assets. The other is generating screens and components as code. Both appear among the capabilities the listing names, which it closes with "…and much more." The server is built in to the Sketch Mac app.